For years a family doctor in a small practice has had an idea for an app that would help in his clinic, but he has written very little code and assumes that this rules him out. Anthropic's webinar "Claude Code for Healthcare: How Physicians Build with AI" presents people in a similar position. It features healthcare professionals such as Dr. Graham Walker and Dr. Michał Nedoszytko, who use Claude Code and Claude Cowork to build clinical applications without extensive coding backgrounds. Walker is an emergency medicine physician and Nedoszytko is a cardiologist. Anthropic says viewers will come away with insights and concrete examples of how to get started building. Because the webinar is on demand, the doctor can watch it after clinic hours.